Building a new website, getting a site onto its own domain, and publishing a page that already sits in the conversation are three separate jobs. In Claude, the WeInc plugin handles them with three items, named make-website, own-domain and put-page-online respectively. Those three make up the full "What's included" list on WeInc's Claude marketplace listing.